**My plan is to create a customer's external key in the Claude API now and add their user profile later. Any problem with that?**

Yes, that plan won't work. A user profile, which represents one of your customers, can't be added to a key after creation. If you call `POST /v1/organizations/external_keys` without `user_profile_id`, the key stays unbound, and an unbound key can only be attached to a Workspace that has no user profile. It could never be attached to a Workspace that carries your customer's profile.

Omit `user_profile_id` only for your organization's own key, never for a customer's. For a customer's key, include their user profile ID in the create request itself.